**Finding out who belongs to a group in the Claude Compliance API**

To see which members belong to a particular group, a client of the Claude Compliance API sends a GET request to a path built from that group's identifier. The identifier sits between the `groups` and `members` segments, in the position marked `group_id`:

```
GET /v1/compliance/groups/{group_id}/members
```

Because the group is named in the path itself, each such request concerns one group. The operation is called List Compliance Group Members.